**`tool_addition` / `tool_removal` blocks versus runner methods (Anthropic TypeScript SDK)**

`tool_addition` and `tool_removal` blocks can be appended to the conversation by your own code to change a tool. `BetaToolRunner`, the SDK's beta helper that executes tools, offers `addTools()` and `removeTools()` for the same job under the `inline-tools-2026-09-15` beta. The two approaches must not be combined for the same tool: for any given tool, use either the methods or blocks that you append yourself.